What matters most to you, and your preferred way of communicating, are things that you alone know. Deadlines are different, since they can be seen in the apps you have connected. This gap explains why sharing your preferences is part of working with Claude Duet: the proactive agent can view those dates itself, and it becomes more helpful toward your goals once you supply the priorities and communication style as well.